A dependency on live external state is something to record at the very start of building an eval for a Claude app. Examples include a database, a search index and a customer's private documents. A flow that relies on such state needs fixtures or a test instance for the eval to be reproducible. Whether these already exist shapes every design decision that follows, so the check cannot wait until later.